Live captions for online auctions are translated by Claude on Priority Tier, and the developer wants to see how much traffic that tier handles. Searching the daily cost report turns up nothing for it.

Nothing is broken. Priority Tier costs use a different billing model, so the legacy Usage and Cost API leaves them out of `/v1/organizations/cost_report`. Priority Tier usage is tracked through the usage endpoint instead: filter or group by `service_tier` and look for the value `priority`.

```bash
curl "https://api.anthropic.com/v1/organizations/usage_report/messages?\
starting_at=2025-01-01T00:00:00Z&\
ending_at=2025-01-08T00:00:00Z&\
group_by[]=service_tier&\
bucket_width=1d" \
  -H "anthropic-version: 2026-10-21" \
  -H "x-api-key: $ANTHROPIC_ADMIN_KEY"
```

This shows token usage for the tier, not its cost. Both endpoints require Admin API credentials and support Claude Console organizations. New integrations belong on the Usage and Cost Analytics API (beta).